**Q: I thought `/eval-builder` was just for code review. Can I sanity-check a custom Claude Approvals classifier before I merge it?**

Yes. At the Claude Code prompt in your terminal, run `/eval-builder classifier` followed by the classifier's name. For one named `change_risk`:

```text
/eval-builder classifier change_risk
```

Classifiers have one extra condition: the `outputs` key has to use `criteria` or `ordinal` types.

The general requirements for this public beta command also apply. You need a Claude subscription (remove `ANTHROPIC_API_KEY` if it's set, since API keys aren't supported), Claude Code v2.1.346 or later, telemetry left on, and a full clone of a Git repository whose history includes bug fixes or reverts. Organizations with HIPAA enabled can't use it on a Claude subscription. Classifier evals count toward your usage.